**Decision guide: what should thinking do in your Claude application?**

Thinking lets Claude reason through a problem before it answers. It is a stable feature on the Claude API, Amazon Bedrock, Claude Platform on AWS, Claude Models on Google Cloud and Microsoft Foundry. Three questions settle most of a design.

**Do users wait for the reply on screen?** If so, stream thinking summaries. The application shows a summary of Claude's thinking as it arrives and follows it with the answer. Writing the summary has no charge, but the full thinking behind it is billed as output tokens. An application that hides the text pays the same amount, since the bill is equal for every `display` value. Choose what to show for the user's sake, because the choice does not affect cost.

**Does the task need several tool calls?** Combine thinking with tool use. The result is an agent that reasons between its tool calls and keeps that reasoning from one turn to the next. This fits work in which the right next call depends on what the last one returned. Each request of a tool loop has its own `max_tokens`, a hard limit on thinking and text together. A task budget covers the whole loop, but it is a target and not a cap.

**Which model will run it?** Both designs start from the `thinking` field, which configures the feature. A value of that field does not mean the same thing on every model, so check it against the exact model you call, whether that is `claude-opus-5-5` or `claude-haiku-5-5`. Look up the display defaults as well, along with the limits that apply when thinking is in use.